**OpenSTAAD MCP Server: terms**

The OpenSTAAD MCP Server is a connector made by Bentley Systems Inc. that lets Claude interact with STAAD.Pro models through the OpenSTAAD API. Use of this connector is subject to the Bentley Systems Terms of Use. Its Claude marketplace listing links to those terms at www.bentley.com/legal/web-properties-terms-of-use.